Tomasz reviews code for a small software studio. A teammate's collaboration tool for Zoom meetings is nearly ready to go public, and he has been asked to check the security side before it ships. What should he confirm?

The App Publishing Checklist in the Zoom plugin's in-meeting apps guide (partner-built, in the GitHub repository anthropics/knowledge-work-plugins) contains four security items:

- OWASP security headers on all responses
- HTTPS enforced, valid SSL certificate
- PKCE OAuth implemented
- Domain allowlist configured

The headers item says all responses, so Tomasz checks each response the app returns rather than only the main page. The HTTPS item has two parts, enforcement and a valid certificate. The same checklist ends with submitting the app to the Zoom Marketplace.